Legal and HR liability is the risk when a job post or offer letter contains a made-up salary, such as "USD 120,000–USD 150,000 DOE" written although no range was supplied. If the user has given no compensation, Claude is told to leave the range out of the job post altogether and to put `[ANNUAL SALARY — confirm with HR]` in the offer letter as a placeholder. The guidance is the fifth pitfall in the gotchas file of job-post-builder, a skill in Anthropic's small-business plugin whose instructions say "Don't invent a range."